**Rejecting a marketplace whose manifest has another name**

Claude Desktop on 3P (third-party deployments) can turn away a plugin marketplace when its manifest carries a name other than the one the administrator intended. The administrator writes the intended manifest name into that marketplace's entry in `allowedPluginMarketplaces`, and a mismatch causes rejection. The string field that holds the name is `expectedName`.

```json
{
  "source": "url",
  "url": "https://example.com/marketplace.json",
  "expectedName": "team-marketplace"
}
```